**Knowing which subagent used which tool**

With several subagents working on one request, a developer may want to learn that RESEARCHER-1 ran WebSearch or that DATA-ANALYST-1 ran Bash, at what time, with which input parameters, and with what results. The Claude Agent SDK's Python demo called the Multi-Agent Research System (`research-agent` in `anthropics/claude-agent-sdk-demos`) captures agent, tool name, timestamp, inputs and outputs for all tool calls. The mechanism behind this record is SDK hooks, which intercept each call.